**`EAGAIN` in a parent process that shares a control descriptor**

A shell that opened a pipe with `exec 3<fifo`, or a parent that handed over a descriptor with `pass_fds` and kept using it, can start getting `EAGAIN` from reads that used to block. The cause is the non-blocking flag, which lives on the open file description and so reaches every holder of that description. The Anthropic Sandbox Runtime (`srt`) sets this mode on a pipe or socket passed to `--control-fd`, its config update channel, which is why that end should be dedicated and read-only.